Users of a journaling app can tap an old message and fix a typo, and the app then resends the corrected thread. Since switching to Claude Fable 5.2, those threads fail with a 400 error, and the app's automatic retry fails identically each time.

On Claude Fable 5.2, every `thinking` block is valid only against the `system` prompt, `tools` and messages that came before it. The prefix check verifies this on each request. Once the typo is fixed in place, a thinking block sent back from a later turn no longer matches, and resending the same request body can't clear the error.

Because this app builds the `messages` array itself, its history needs to be append-only: a correction goes in as a new message and the original stays untouched. `system` and `tools` remain frozen for the whole session.